A customer service coordinator at a machine shop wants to know which of yesterday's floor problems put a delivery promise at risk. In the claude-for-manufacturing plugin, part of Anthropic's claude-plugins-official repository, that information sits in the pulse day record, the row that the `morning-plant-pulse` skill writes for each site and production day. Its required `exceptions` field is a list of objects, and each object has a `ref`, a `kind` and a `commitment_impact`. The contract's sample entry reads:

```yaml
exceptions:
  - { ref: WO-88412, kind: late_job, commitment_impact: "Example Hydraulics PO ships 2 days late" }
```

One rule limits what the coordinator will find in the list. Class 6 records are never included unless they carry `contradicted_by` in the dataset, and when they do, the entry's `kind` is `one_sided_contradicted`. A day without exceptions still has the field, written as `exceptions: []`.